**Q: Our project folder on the host has hundreds of old Claude Code sessions. How many does Claude Desktop look at for the `/resume` list?**

On Amazon Bedrock with a Linux or macOS SSH host, Claude Desktop first runs `claude auth status` on the host, which opens no session. Claude Desktop 7.37095.0 or later then skips the sessions that it already has for that host and checks up to 60 of the folder's other session files, starting from the newest.

Metadata covers more files. Names, sizes, and times reach the device for up to the folder's 200 newest session files, or more if the folder's path on the host is over 200 characters long, and for up to 20 in each of the folder's worktrees.